**I typed `loglevel: warn` in my Claude Enterprise MCP tunnel config, and now the proxy won't come up. Can one typo really do that?**

Yes. `mcp-proxy` doesn't start when its configuration holds a key that it doesn't recognize, and the correct name is `log_level`. It accepts `debug`, `info`, `warn` or `error`, and it defaults to `info`.

The other fields are `routes`, `upstream.allowed_ips`, `upstream.tls.ca_file` and `upstream.tls.include_system_cas`. A dot in those names marks a nested key, so this is how two of the fields look in YAML:

```yaml
log_level: warn
upstream:
  tls:
    include_system_cas: true
```

All of these fields configure `mcp-proxy` itself. They don't configure a forward proxy that your network may use.